A protocol treasurer opens a monthly movement export, sees a large outflow total for one wallet, and scrolls around looking for the day it happened. No dates are there.

The TRES Finance Asset Roll Forward report (`ASSET_ROLL_FORWARD`) is summary-level only and does not contain individual transaction dates. It gives totals such as Open Balance, Inflows, Outflows, Fees and Close Balance in token units.

For this case, the tres-report-advisor catalog in the TRES Finance plugin for Claude Code says to also export the Transaction Ledger when a user needs transaction detail. That report has API type `BASIC_RAW_TRANSACTIONS` and includes columns such as Timestamp, Token Amount, TX Hash and Wallet Name. The treasurer keeps the roll forward for the totals and uses the ledger to find the dated transactions.